A game studio's engineering lead, an Owner on its Claude for Enterprise plan, has centrally blocked Claude Code from reading a secrets folder. He wants evidence from a real laptop that the block took hold. The rule is in the server-managed settings that he saved at **Organization settings > Claude Code > Managed settings** on claude.ai:

```json
{
  "permissions": {
    "deny": [
      "Read(./secrets/**)"
    ]
  }
}
```

The check takes two steps on a developer's machine. The developer restarts Claude Code, since clients fetch server-managed settings at startup as well as hourly. The developer then runs `/permissions`, which displays the effective permission rules, so the lead can confirm that the managed rule is active.

Seeing the rule listed doesn't remove its limits: with `Read` rules alone, programs such as scripts and MCP servers can still open the denied files. Server-managed settings are available on Teams and Enterprise plans.